**Our team keeps losing track of who changed which Claude agent or environment. We'd love to have all of it in version control like the rest of our config. What's the recommended approach on Claude Platform?**

Use the Anthropic CLI, `ant`, and specifically its `ant apply` command. It is the recommended way to keep these Claude Platform resources as version-controlled files. Six kinds of resource are covered: agents, environments, skills, memory stores, vaults and deployments. So the approach reaches beyond the agents and environments you asked about, and your skills, memory stores, vaults and deployments can live as files in the same repository. `ant apply` also has a documented CI setup if you want to run it from a pipeline.